`./agents/setup.sh` provisions the road trip planner, a quickstart in the anthropics/claude-quickstarts repository under `managed-agents/roadtrip-planner`. It runs `ant apply` to create an environment, a vault and two agents on Claude Managed Agents. If the script gets a 404 on `/v1/environments` or `/v1/vaults`, the organization is not enrolled in Managed Agents. The quickstart's debugging guide gives two fixes: request access, or switch orgs.

```bash
./agents/setup.sh
```